**The editor extension that no longer arrives on its own**

On a new laptop, Tomás opens his editor's built-in terminal and starts Claude Code. He expects the editor extension to show up the way it did on his old machine, but nothing gets installed.

This is intended. Claude Code 2.1.318 (November 4, 2026) changed startup so that launching Claude Code in an IDE terminal no longer installs the IDE extension. It no longer updates an existing one either, so starting Claude Code there won't bring an older copy up to date.

Tomás has two ways to get or update the extension. He can start Claude Code in a terminal outside the IDE and run:

```
/ide
```

He can also open his editor's extensions view and handle it there. The `/ide` route is for an outside terminal, not the terminal panel inside the editor.